A person unsure which email address their Claude account uses, such as an Apple Hide My Email relay address, can look it up if they are already logged in to Claude for iOS. At the bottom of the app's side menu is a gear or the user's initials, and tapping it leads to where the address is listed, under Settings.